**Plan: `cd` into the repo and export my env vars once at the start, then let later calls inherit them. OK?**

Don't depend on it. In a Claude Managed Agents cloud environment with async tools, all the scripts that the agent runs on a thread share that thread's `bash` shell. The working directory and environment variables can carry over from call to call, even between scripts, but the shell can restart at any time.

Sharing has another effect: a call can wait until the running one ends. Background processes are no safer than shell state. One that a call leaves behind doesn't keep the session `running`, can outlive an interrupt, and can stop when the sandbox gets no calls for a few minutes.